The **Tiers** page in Claude for government lists the seat tiers available to an organization, where a seat tier sets the Claude models a user may access and how much the user may spend. Organization owners open it at **People > Tiers** in the organization admin portal. A switch below the list adds the tiers on which the organization has no seats. Tenant administrators get to that portal by using **Switch to org view** in the footer of the tenant view.